**Code review: handling a structured outputs reply in Python**

The submitted handler uses the Anthropic Python SDK. Its `ask_claude` helper calls `client.messages.create` with `claude-opus-5` and sends a repair ticket JSON schema in `output_config`, the Claude API feature called structured outputs. `send_worker` and `send_to_manager` are the app's own functions.

```python
def handle_message(message):
    response = ask_claude(message, max_tokens=4000)
    text = next(b.text for b in response.content if b.type == "text")
    send_worker(json.loads(text))
```

**1. The handler never reads `stop_reason`.** A schema doesn't prevent Claude Opus 5 from stopping before the JSON is complete, and the API returns no error for a cut-off reply. The response's `stop_reason`, which tells why Claude stopped, must be checked on every call. Suggested revision:

```python
import json


def handle_message(message):
    response = ask_claude(message, max_tokens=4000)
    if response.stop_reason == "max_tokens":
        response = ask_claude(message, max_tokens=16000)

    if response.stop_reason == "end_turn":
        text = next(b.text for b in response.content if b.type == "text")
        send_worker(json.loads(text))
    else:
        send_to_manager(message)
```

Now a truncated ticket gets one retry at 16000, parsing happens only on `end_turn`, and every other outcome reaches the building's manager.

**2. API errors remain unhandled.** Neither version deals with a rate limit error or similar failures. Please add that handling so no tenant message is lost.

**3. Check how `send_worker` compares `trade`.** The schema restricts it with `"enum": ["plumbing", "electrical", "heating", "other"]`, yet Claude Opus 5 might alter a value's capitalization. The comparison should ignore case.

**4. A finished ticket isn't necessarily accurate.** It can carry a wrong detail, such as the wrong apartment. Confirm that the tenant lives in the apartment on the ticket before dispatching anyone.